One second after launching his containers, a developer for a food-truck location app checks whether his machine has linked up with the outside, gets a blank result, and assumes he copied something wrong.

He is running the quickstart stack for MCP tunnels on Claude Platform, a research preview (access by request) through which Claude calls a private MCP server. The stack's two containers are a proxy and cloudflared, and cloudflared's log shows whether it has connected. On macOS or Linux:

```bash
docker compose logs cloudflared | grep "Registered tunnel connection"
```

In Windows PowerShell:

```powershell
docker compose logs cloudflared | Select-String "Registered tunnel connection"
```

The expected output is four matching lines. Nothing at all right after `docker compose up -d` can simply mean the containers are still starting, which takes a few seconds. He waits briefly and runs the same command again.